A paralegal named Devon is setting up tools for a small office. Asked how long borrowed legal reference material should be trusted, he types "not too long, rules here change a lot." In the Legal Builder Hub plugin, that answer does not pass. The cold-start-interview skill tells Claude to reject free-form prose for freshness reminders, the age limits after which the user is reminded to verify bundled material, and to ask again. Each answer must have the form `N days`, `N months` or `N years`, with `N` a positive integer no greater than 120.

Devon has two ways to answer. He can give a single number, such as `4 months`, which applies to regulatory content while the other categories keep their defaults. He can also answer per category, for example `90 days` for regulatory content and `9 months` for procedural content.